**File existence checks in plugin-dev's command-development skill**

The file existence check is a validation pattern for Claude Code slash commands taught by the command-development skill of the plugin-dev plugin. Its example tests the path given as the first argument, `$1`:

```markdown
---
description: Process configuration
argument-hint: [config-file]
---

Check file exists: !`test -f $1 && echo "EXISTS" || echo "MISSING"`

If file exists:
Process configuration: @$1
Otherwise:
Explain where to place config file
Show expected format
Provide example configuration
```

The `!` with backticks runs bash inline, and `@$1` references the file so that it can be processed.